**Why some repositories get no reviews after a GitHub organization is covered**

An admin covers a whole GitHub organization with Claude Code Review, yet only part of its repositories receive reviews. One cause is a choice made at install time, when someone gave Claude access to a selection of repositories instead of all of them. In that case, Claude reviews the selected ones only. The fix is made on GitHub, by widening the repository access of the Claude GitHub App so that it includes the remaining repositories.